**Commands that reached the desktop app and SDK sessions in 2.1.260**

Users of the desktop app, Remote Control, or another headless Claude Code session (`-p` or the Agent SDK) got two more commands on September 3, 2026, with version 2.1.260. The plugin reload command showed up in the Claude Code Desktop and SDK command lists as `/reload-plugins`. The advisor command became usable as typed text: `/advisor <model>` took a model argument, `/advisor off` was the off form, and plain `/advisor` was accepted as well.